Liam, an associate general counsel, keeps deal documents in his Downloads and Dropbox folders. He starts setting up the corporate-legal plugin from inside a project folder and sees a warning about which files can be read.

That warning is the install scope check in the plugin's cold-start-interview skill, from Anthropic's claude-for-legal GitHub repository. If the working directory is inside a project rather than the user's home directory, Claude is told to say once, before the orientation, that the plugin may be project-scoped, in which case Claude can read only files in that directory.

Liam is asked to confirm one of two choices before setup proceeds. He can continue with project scope and move his files into that folder, or pause and reinstall user-scoped as described in QUICKSTART.md. When the working directory is the home directory, the check is skipped silently.